Imported tasks, plugins, and skills reach Claude Desktop on 3P (third-party deployments) switched off, and local MCP servers run only after the user adds them in a dialog; these need `scheduledTasksEnabled`, `userPluginUploadsEnabled`, `skillCreationEnabled`, and `isLocalDevMcpEnabled` on. By contrast, memory and some app preferences take effect immediately. Non-live artifacts can be listed and opened unless their type's setting is off. Users start such imports in Settings → Import & export, from a Claude.ai data export, the device's earlier sessions, or another device's Claude Desktop export confirmed as theirs. The switch is the `enabled` attribute of `claudeAiImport`, a boolean that defaults to false.